Token audience registration comes first when federating Microsoft Entra ID with the Claude API. It consists of creating one app registration, together with a service principal, that stands for the Claude API in your tenant. The step is done once per tenant, and all workloads in that tenant request their Entra tokens for this one audience. It cannot be postponed: Entra issues tokens only for audiences that exist in the tenant, so token requests fail until the registration is in place.